A federation rule can span several workspaces or all of them, and a Terraform pipeline that uses such a rule on the Claude API has to say which workspace it means. That choice goes in the federation profile file, the one that also names the rule, service account, organization and token file. Its `workspace_id` setting tells the Anthropic Terraform provider where to act.